**What does a properly presented shortlist of Claude API cost levers need to contain?**

List the levers (possible changes such as caching, batch or lower effort) in order of savings ceiling, the most each could save. Put the profile evidence behind every number, and state where the list stops. Label the list as ranked by savings ceiling, so that nobody reads it as a work sequence. The order of application is separate. Free wins, which lower cost without lowering output quality, come first, starting with prompt caching. Tradeoffs such as effort and model choice come last, because they change what the model can do. A lever ranked first by ceiling can therefore be among the last applied.